Designing a new feature for an app or website that already exists calls for real context, says Nate Parrott, a product designer at Anthropic. Two routes supply it: working from the local codebase in Claude Code, or connecting GitHub. Either way, Claude pulls in the product's components and current screens and begins from them. By Parrott's July 2026 account, recreating existing designs at pretty high fidelity is possible, though it takes a few tries. The product he is describing is Claude Design, in beta at the time.